**Spans from the Claude API are arriving in our collector with timing and token counts, but there's no prompt or response text. Is something broken?**

That is the default behavior. An OpenTelemetry destination created with `POST /v1/organizations/telemetry_destinations` has a `traces.content_mode` setting that decides what the exported spans contain, and it defaults to `"metadata_only"` on create. In that mode, spans carry identifiers, timing, status, token counts, and similar metadata. They don't carry prompt text, completion text, or tool inputs and outputs.

Sending `null` for `traces.content_mode` on an update also sets `metadata_only`. The other mode, `"content"`, adds message and tool content to the same metadata, but an organization with a data-handling restriction, such as under HIPAA, can't choose it.